**I'm writing a parser for Cowork's OTLP endpoint history and assumed every value is a clean URL. Which other forms should it expect?**

Several. In the Claude Compliance API activity `org_cowork_otlp_settings_updated`, the fields `new_otlp_endpoint` and `previous_otlp_endpoint` describe the Cowork OpenTelemetry export endpoint, normally as scheme, host and port. An endpoint that was entered as just a host and port, with no scheme, is recorded as entered. An empty string means the endpoint was cleared. The literal `<unparseable-url>` means it was entered in some other form, for example text that is not a URL, or a URL whose port is not a number.

Either field can also be null (unset, or not modified by this update), and `previous_otlp_endpoint` can additionally be `<redacted>` or `<unavailable>`.